**Get Slack Channel (Claude Tag, beta Organization API)**

Get Slack Channel, part of Anthropic's beta Organization API, returns one Claude Tag Slack channel together with its settings.

```
GET /v1/organizations/claude_tag/slack_channels/{id}
```

By default, `settings` holds only what the channel itself stores. A setting that is null there is not set on the channel and is inherited. When the request uses `include_inherited=true`, `settings` instead holds what applies in the channel once the settings levels above it are taken into account.